`AwsBackend` is the Java class that directs an Anthropic client to Claude Platform on AWS, the Anthropic-operated access to Claude through AWS. It comes with `com.anthropic:anthropic-java-aws`, which must be added beside `anthropic-java` at the same version. The backend is handed to the client builder:

```java
import com.anthropic.aws.backends.AwsBackend;

AnthropicOkHttpClient.builder().backend(AwsBackend.fromEnv()).build()
```

The service requires a region (`AWS_REGION`) and a workspace ID (`ANTHROPIC_AWS_WORKSPACE_ID`), and offers no default for either one.